**`max_tokens: 0` returned empty content. Did it fail? Is it free?**

It didn't fail, and it isn't entirely free. A `max_tokens: 0` request on the Claude API is a pre-warm: it writes the prompt cache ahead of real traffic and returns immediately. The normal response has:

- `content: []`
- `stop_reason: "max_tokens"`
- a populated `usage` block

Billing has two parts. No output tokens are billed, because none were produced. The usual cache-write charge does apply to the tokens reported in `cache_creation_input_tokens`. This approach replaces the older `max_tokens: 1` workaround, so there is no single-token reply to throw away.